After years of building wireframes and tuning checkout buttons, a user experience designer wonders what her job becomes if the site starts making its own decisions. Justin Wexler, President of Netomi, whose ADX Studio product lets a brand's whole site adapt to each customer, has a view on this. Today, he says, digital teams spend much of their time designing pages, mapping customer journeys, and optimizing individual conversion points, which means they decide how customers should experience the brand long before those customers arrive. When the experience itself can reason, Wexler says the role changes. Teams define three things: what the brand stands for, what it wants to achieve, and the trade-offs it is willing to make. They direct that intelligence in Cortex, the Claude-powered interface in ADX Studio.